Profitability Analysis takes one page in the earnings-analysis skill's report template, part of Anthropic's anthropics/financial-services repository. It covers gross margin drivers and trends, operating margin, below-the-line items such as interest and tax, and a reconciliation of adjusted EPS (earnings per share) to GAAP (generally accepted accounting principles) EPS. The Margin Analysis table shows gross, operating and net margin over four quarters, with year-over-year change in basis points. Key drivers follow, positive ones marked + and negative ones marked -.